# Code review: a `claudeMd` key in Claude Code project settings

**The change.** A contributor added this block to a repository's Claude Code project settings, described as "stop Claude from pushing to main":

```json
{
  "claudeMd": "Always run `make lint` before committing.\nNever push directly to main."
}
```

**Comment 1: wrong layer.** The `claudeMd` key carries managed CLAUDE.md content, the instructions an organization gives Claude centrally, inside `managed-settings.json` as an alternative to deploying a separate file. Only managed and policy settings honor it. In project settings, where it sits now, it has no effect, and the same goes for user or local settings.

**Comment 2: check the reach before moving it.** Once in managed settings, this text applies to all users on the machine in any repository. It takes the precedence of a managed CLAUDE.md file and loads before user and project CLAUDE.md. If `make lint` matters only here, commit the line to this project's CLAUDE.md.

**Comment 3: text won't enforce the ban.** CLAUDE.md instructions shape Claude's behavior, yet they aren't a hard enforcement layer. Managed settings are, because the client applies their rules whatever Claude decides. To block a command, ask the administrator to use `permissions.deny`, which covers specific tools, commands, and file paths.

**Comment 4: related controls.** Managed settings also hold `sandbox.enabled` for sandbox isolation, `env` for environment variables and API provider routing, and `forceLoginMethod` and `forceLoginOrgUUID` for login method and organization restrictions.

**Verdict:** changes requested.